# Triage log: four 403 tickets from one week

This is an example log from a platform whose organization Anthropic has limited to billing customers. It uses linked billing (Claude Platform OAuth, beta) and can't pay for Claude API requests itself. The codes were read from `error.details.error_code` on `/v1/messages`.

**Ticket 1: nightly summary job, `linked_billing_required`.** The job neither set `bill_to: "user_profile"` in `billing_policy` nor used a customer's access token, so it billed no customer. A proposal to resend with `bill_to: "self"` was rejected, since that fix doesn't work for a limited organization. The job now bills the customer whose data it summarizes, and it sends the `user-profiles-billing-2026-10-01` beta header that requests with `billing_policy` need.

**Ticket 2: internal demo account, `linked_billing_required`.** The demo's user profile was linked to our own organization, the one that owns the OAuth app. Such a link works only while the app's status is **Testing**, and the app had left that status. The request must bill a customer's profile instead.

**Ticket 3: one customer, `linked_billing_required`.** The request named the right profile, but its `access_type` wasn't `passthrough`. We updated the profile with `"access_type": "passthrough"`. An immediate retry still failed, which is expected because the change can take about 10 minutes to take effect.

**Ticket 4: background worker, `user_profile_not_billable`.** This was a different code with a different cause. The worker still authenticated as the service account that we had replaced as the app's operator, and that account now operates no OAuth app. An API key that isn't bound to a service account would have been refused in the same way. We switched the worker to the current operator service account; a customer's access token would also have been accepted. No customer needed to link again.